**I use stacked branches. Will `/code-review` compare against my repo's default branch and drag in everything underneath?**

If your stack is managed with Graphite or git-town, Claude Code v2.1.347 or later handles it. When you run `/code-review` with no target and Claude Code detects the stack, the review compares your branch against its parent branch. That replaces the usual baseline, which is the default branch of your `origin` remote. Two conditions matter: you need that version or newer, and the stack has to be detected. You can always choose the comparison yourself by passing a target such as `main...my-feature`, which reviews one branch against another.